Imagine that one variant in a hillclimb eval jumps in score for reasons the author doubts. The Claude API skill's report can carry that doubt to readers as a WARNING badge whose hover text explains the concern. Marking a variant this way does not hide it, so its numbers still show in tables and charts and readers weigh them with the caution in view. The field that triggers the badge in the hillclimb state schema (v2) is the variant's `suspicious.note`.